A receiving inspector has a caliper reading, a drawing tolerance and a count of bad castings on her clipboard, and wants to know where each piece belongs in the report. The NCR contract of Anthropic's claude-for-manufacturing plugin lays out the finding portion of a nonconformance report (NCR). Four fields are required: `condition_found`, a string holding the observed condition; `is_subjective`, a boolean; `qty_found`, a number or null; and `uom`, the unit of measure paired with that quantity. Her readings go in `measurements`, a list of objects marked "Degrades." Each entry holds characteristic, measured, nominal, tolerance, uom, gage and source_ref. The caliper reading lands in measured, the drawing values in nominal and tolerance, the caliper itself in gage, and the count of castings in `qty_found`.